The audience rule in the Claude for Manufacturing plugin decides where the value of a commercial rate, such as labor, burden or margin, may be shown. It allows four places: the internal cost-basis sheet, the internal margin line, priced downtime in the morning report, and the approval draft in step 10 of the `onboarding` skill. In that draft the value appears once, so the plant can check it. The rule is written in the plugin's `shared/secret-config.md` file in Anthropic's claude-plugins-official repository.